In `inline` JWKS mode, a Workload Identity Federation issuer on Claude Platform must be updated with the new keys whenever they rotate. JWKS stands for JSON Web Key Set, the issuer keys used to verify a JWT. In `discovery` and `explicit_url` modes, the requirement is that the JWKS endpoint be reachable on port 443. The exchange returns `401 authentication_error` if the JWKS fetch fails, the JWKS is stale, or the JWT was signed with a key that is not in it.